An infrastructure engineer at a small biotech receives a ticket: the scientists need something for their protein design jobs to run in. He wants to know what goes inside and whether the jobs will fetch model files when they start.

Route B of Binder Gauntlet, the plugin in Anthropic's anthropics/life-sciences repository that runs GPU steps as cluster batch jobs, needs a container image on Kubernetes that is pullable from the team's namespace. It holds the design tools from section 4 of the Binder Gauntlet guide, their weights, `bash` and `tar`. Building it falls to whoever administers the compute, and each tool's own repository serves as its install guide. The weights go in at build time so that no job downloads anything. `TOOLS.md`, the file that tells Claude how to call each tool, records what went into the image and how each tool is called inside it.